Editing some other part of a Claude Managed Agents (beta) agent leaves its multiagent settings untouched, provided the `agents.update()` call omits the `multiagent` field; everything stored there survives. Moving the agent to a different kind of block has the opposite effect. When an update changes the `multiagent` block's type, for example to `multiagent_20261001` from the other type, nothing is merged, and the block that was sent replaces the stored one completely.